Not every eval of a Claude app has to live in version control. A one-off measurement that nobody plans to repeat can stay out of the repo, which is the "Don't commit" choice. An eval that will be rerun fits "Commit the eval", the recommended choice, which leaves out `traces/`. "Commit the eval and transcripts" adds `traces/` and pays off only if those transcripts are evidence the user wants stored in the repo. These three choices conclude the `/claude-api build-eval` workflow.